**Briefing: what stops or holds an RFQ in Claude for Manufacturing**

The supplier-quote-request skill in the Claude for Manufacturing plugin, a reference implementation that is not actively maintained, prepares requests for quote (RFQs) to suppliers. It separates problems that block the work from those that hold a draft or simply get listed.

**Blocks.** A revision mismatch and restricted technical data are the two hard stops. Neither is a warning, neither can be overridden in conversation, and each needs its owner at the plant. Where a supplier-caused flag triggers the work, the skill verifies that the flag is already approved.

**Holds.** Each supplier gets its own email draft under `=== SUPPLIER EMAIL — SENDABLE — <supplier> ===`. The word `HELD` takes the place of `SENDABLE` if the address or response date is missing, the revision is unverified, or approval is undecided. The RFQ package itself is never marked `HELD`.

**Gaps.** The missing-items list states what is absent, why it matters, where it should have come from and the search that missed it. A document search that returns nothing means "not found by search"; the document may still exist.

**Visibility.** Documents are printed in full in the reply, apart from the bid comparison page, since one that exists only on disk has been neither seen nor checked. Optional copies are Word or Excel, never `.txt`. Records for other skills are saved and summarised, and the name on an approval is asked for, never taken from the account.

**Systems.** No vendor, purchase order or award is written to the ERP. The Supply Chain command-center page, carrying the sourcing signal and RFQ package, is an artifact the user places. It closes Chain 5, and `root-cause-capa` owns the Quality-side page from the same run, for a separate audience.